**The `email` optional claim for a Claude OIDC app**

The `email` optional claim is the token setting to inspect for the SSO email when Claude's app in Microsoft Entra ID uses OIDC. It is found in the Entra Admin Center under App registrations, not Enterprise applications: select the Claude OIDC app and click "Token configuration." Cross-reference it with the SCIM attribute mapping to see whether the two match. If `email` isn't configured as an optional claim, add it there. The check is for OIDC apps only, on Enterprise plans and Console organizations using SCIM provisioning.